A Control block is one of the four content block kinds that Anthropic's Compliance API returns from "Retrieve remote session messages", alongside text, tool use and tool result blocks. The endpoint is:

```
GET /v1/compliance/apps/sessions/remote/{claude_remote_session_id}/messages
```

The block has `type: "control"` and records a control event in the remote session. Examples are a request for permission to run a tool call, an answer to that request, and a request about a tool call on the user's own computer. It holds identifiers and decisions only, so the tool's input and output are never inside it.